**Q: Hi, I'm new to Zoom development. I've been hunting for the endpoint my server can call to drop a user straight into a meeting. Which one is it?**

The Zoom plugin for Claude, a partner-built plugin in Anthropic's knowledge-work-plugins repository, treats that search as a common mistake. Its meeting-links guide specifically flags expecting an API endpoint to "join a user to a meeting".

The guide offers two routes instead. With the first, you send the user to the Zoom client or Zoom web client through the `join_url`, which is the meeting link; this fits when you need no embedded UI in your application. With the second, you use the Zoom Meeting SDK, which fits when the meeting must be embedded inside your app or you need SDK-level control over the experience.